**"Fix generator-owned behaviour upstream" in anthropic-sdk-python**

"Fix generator-owned behaviour upstream" is a rule in the CLAUDE.md of anthropic-sdk-python, most of which is generated from an OpenAPI spec. It sorts problems by origin. Broken generated plumbing, namely retries, SSE parsing or serialization, is a generator bug. A real response that the generated types can't parse is a spec bug. The rule also notes that the model name used in `tests/api_resources/` comes from the spec's `example`.